The native bridge and backend automation are the two optional layers in the Zoom Virtual Agent architecture, as laid out by the virtual-agent skill of the partner-built Zoom plugin for Claude. The native bridge is for Android/iOS. Backend automation uses OAuth together with REST knowledge base (KB) APIs. Both are listed after the host app, the Zoom Campaign SDK (`zcc-sdk.js`), campaign or entry routing, and bot conversation state.